When a question is factual and simple, and Claude could settle it with just one or two tool calls (individual uses of a tool, like a search), the capability to pick is web search. Asking who won a game last night is this kind of question. Of Claude's three options for finding information and solving problems, which are web search, extended thinking, and research, web search is the one suited to short lookups.